Because Anthropic has no control over which tools plugin developers make available, and has no way to verify that the tools will work as intended or stay unchanged, users are told to rely only on plugins from developers they trust. That caution is printed below the tool list on the Claude marketplace page for the Bitly plugin, which manages Bitly links and QR Codes from Claude.